# Reference card: beta headers you may send with Claude Fable 5.2

Several of these headers exist because of the prefix check, which returns a 400 error on Claude Fable 5.2 and Claude Mythos 5.2 when `system`, `tools`, or an earlier message has changed ahead of a thinking block.

**`compact-2026-09-04`** enables compaction on demand (beta). You pick the moment at which a summary takes the place of older turns. The feature helps keep history append-only, as the prefix check requires.

**`inline-tools-2026-09-15`** enables mid-conversation tool changes (beta): tools are added or removed through a `role: "system"` message, and `tools` stays untouched. Send it on the Claude API, Claude Platform on AWS, Claude Models on Google Cloud (Anthropic managed), and Microsoft Foundry.

**`mid-conversation-tool-changes-2026-07-01`** handles tool changes that name a tool by reference, on the platforms that support it.

**`thinking-binding-controls-2026-08-01`** allows `thinking.block_binding.prefix_mismatch_behavior` to be `"drop_block"`, which discards affected thinking blocks in place of the 400 error. One case involves the advisor tool (beta). An executor moving to a 5.2 model needs its advisor's `model` set to `claude-fable-5-2` or `claude-mythos-5-2` at the same time, and that counts as editing `tools`. Doing it in new conversations is the recommended route; otherwise a request that resends earlier thinking blocks fails without `"drop_block"`.

**`computer-use-2025-11-24`** goes with the earlier `computer_20251124` computer use tool. Claude Fable 5.1 takes that tool with this header, and also takes the `computer_toolset_20260801` toolset. On Claude Fable 5.2 and Claude Mythos 5.2, use the toolset, because declaring the earlier tool yields a 400 `invalid_request_error` on all platforms but Amazon Bedrock. On Bedrock both models still accept it, and InvokeModel API callers list the value in the request body's `anthropic_beta` array.